A board member or legal counsel who wants evidence of Anthropic's security certifications for Claude can get the reports and certificates from the Anthropic Trust Center. Some documents there are available only on request. For AI management, Anthropic holds ISO/IEC 42001:2023, and it also holds ISO 27001:2022 and SOC 2 Type II.